**Would `{"message": "Review the auth module"}` work as the body when prompting a Managed Agents session?**

That isn't the shape to send. Claude Managed Agents (beta) takes your prompt as an event of type `user.message`. Its `content` is an array of blocks, each like `{"type": "text", "text": "..."}`, and the event is wrapped in a top-level `events` array. POST it to the session's events path:

```bash
curl -X POST https://api.anthropic.com/v1/sessions/$SESSION_ID/events \
  -H "Content-Type: application/json" \
  -H "x-api-key: $ANTHROPIC_API_KEY" \
  -H "anthropic-version: 2026-10-21" \
  -H "anthropic-beta: managed-agents-2026-04-01" \
  -d '{
    "events": [
      {
        "type": "user.message",
        "content": [{ "type": "text", "text": "Review the auth module for security issues" }]
      }
    ]
  }'
```

The agent's reply shows up as an `agent.message` event, which you read by streaming or polling the session's events.